# Worked example: a tool call that needs user input over MCP Streamable HTTP

This trace follows a client and server on the Model Context Protocol (MCP) Streamable HTTP transport, revision 2026-07-28. The client starts with this POST:

```http
POST /mcp HTTP/1.1
Host: example.com
Content-Type: application/json
Accept: application/json, text/event-stream
MCP-Protocol-Version: 2026-07-28
Mcp-Method: tools/call
Mcp-Name: get_weather

{
  "jsonrpc": "2.0",
  "id": 1,
  "method": "tools/call",
  "params": {
    "name": "get_weather",
    "arguments": {
      "location": "Seattle, WA"
    },
    "_meta": {
      "io.modelcontextprotocol/protocolVersion": "2026-07-28",
      "io.modelcontextprotocol/clientInfo": {
        "name": "ExampleClient",
        "version": "1.0.0"
      },
      "io.modelcontextprotocol/clientCapabilities": {}
    }
  }
}
```

The version `2026-07-28` appears twice on purpose. `MCP-Protocol-Version` is mandatory on every POST to the MCP endpoint, and its value has to equal `io.modelcontextprotocol/protocolVersion` inside `_meta`. Had the two disagreed, the server would be required to stop with `400 Bad Request` and a `HeaderMismatch` JSON-RPC error.

Suppose the tool needs an answer from the user before it can finish.

1. The server replies to request 1 with an `InputRequiredResult`. Its `inputRequests` contain `elicitation/create`. No separate server-originated JSON-RPC request is sent. This mechanism, Multi Round-Trip Requests (MRTR), covers sampling and roots in the same way.
2. The client collects the requested input.
3. The client sends `tools/call` again as a new POST with id 2, repeating the original params and adding the `inputResponses` that match the `inputRequests`.
4. The server returns the final result.

Step 3 is a full POST to the MCP endpoint, so it also carries `MCP-Protocol-Version`, again equal to the version in its own `_meta`.